**The API settings page in claude.ai: deleting Admin API keys**

The API settings page in claude.ai has a **Keys** section where a Claude Enterprise organization deletes old Admin API keys. Its address is https://claude.ai/admin-settings/api-access, and in the claude.ai interface it appears as **API** under **Organization settings**. The same deletion can also be done on the API keys page of admin.claude.com, at https://admin.claude.com/api-keys. A typical occasion is offboarding a key's creator, after integrations have been switched to replacement keys.